**Q: As far as I can tell, connecting Claude to Automox is all or nothing: every tool loads, including the ones that change or delete things. Have I got that right?**

That is mistaken. According to its Claude marketplace listing, the official Automox MCP server supports both a read-only mode and modular tool loading. Each is available through optional configuration, so they are settings that you choose to apply. They are relevant given the server's size and contents: it exposes 133 MCP tools across 18 domains, and the tool list includes names such as `delete_device`, `delete_policy` and `apply_policy_changes`. The server itself is packaged as a Claude Desktop Extension.